A Claude legal practice-area plugin, one of the 12 that Anthropic offers with one per legal role, begins with a short setup interview. During that interview the plugin picks up four things from the user: the playbook, the escalation chain, the risk calibration and the house style. Anthropic describes this opening step in the Claude changelog entry on its legal connectors and plugins.